An editor on a research desk is planning page space and needs to know which number-driven chapters a new report will contain, how long each runs and what gets drafted first. Step 3 of Task 5 (Report Assembly) in the initiating-coverage skill sets this out. The skill is in the equity-research plugin of Anthropic's anthropics/financial-services repository. Step 3 has Claude write the quantitative sections, which interpret the financial model, in a fixed order. Financial Analysis comes first at 1,200-1,800 words. Projection Assumptions follows at 2,000-3,000 words, then Scenario Analysis at 1,500-2,000 words; both are marked critical. Growth Drivers is fourth at 800-1,200 words, and Valuation Methodology is last, also at 800-1,200 words. The whole report targets 10,000-15,000 words.